A general counsel learns that shareholders plan to sue, on the company's behalf, over a deal in which a director sat on both sides. Delaware law governs, and he wonders whether a generic checklist is enough. The breach-of-fiduciary-duty template in the claim-chart skill of Anthropic's litigation-legal plugin flags Delaware specifically in its jurisdiction caveat.

According to that caveat, Delaware's framework distinguishes the duty of care and the duty of loyalty (including good faith), and it applies the business judgment rule as a presumption. Entire fairness review applies in conflict transactions. For derivative claims, demand futility and derivative standing rules add significant procedural elements. The template's four baseline elements (fiduciary relationship, breach, causation, and damages or equitable relief) are not the controlling law, so the list is confirmed and, where needed, edited before mapping, with the modifications recorded on the chart's `_elements` sheet.